# Three change requests for a Python app, and the SDK feature that answers each

A product team files three tickets against an application built on the Anthropic Python SDK. Each one is solved at a different level: the client class, the request or the response.

## Ticket 1: "Run through our cloud provider"

The client class changes, together with the pip extra that installs its dependencies.

| Provider | Class | Extra |
| --- | --- | --- |
| Microsoft Foundry | `AnthropicFoundry` | none |
| Claude Platform on AWS | `AnthropicAWS` (beta) | `anthropic[aws]` |
| Amazon Bedrock, `bedrock-mantle` | `AnthropicBedrockMantle` | `anthropic[bedrock]` |
| Amazon Bedrock, `bedrock-runtime` | `AnthropicBedrock` | `anthropic[bedrock]` |
| Claude Models on Google Cloud (Anthropic managed) | `AnthropicGoogleCloud` (beta) | `anthropic[google_cloud]` |
| Claude Models on Google Cloud (Google managed) | `AnthropicVertex` | `anthropic[vertex]` |

## Ticket 2: "Evaluate context editing"

The request changes. Context editing is enabled as a beta feature, so the call goes through `client.beta` and lists the feature's beta header in `betas`. With the standard `Anthropic` client:

```python
from anthropic import Anthropic

client = Anthropic()

response = client.beta.messages.create(
    model="claude-opus-5-6",
    max_tokens=1024,
    messages=[{"role": "user", "content": "Hello, Claude"}],
    betas=["context-management-2025-06-27"],
)
```

Another beta feature would need its own header string in that list.

## Ticket 3: "Log a field that the SDK doesn't document"

The code that reads the response changes. SDK responses are Pydantic models that keep undocumented properties as extra fields. One of them is available by name, as in `response.unknown_prop`, and `response.model_extra` returns the whole set as a dict, which suits a logging line that cannot know the names in advance.